**Prepping a worker host for memory stores: any directories to create?**

*I'm new to this and setting up the machine for a Claude Managed Agents self-hosted SDK worker. My sessions will attach memory stores. Is a writable workdir all it needs?*

It also needs `/mnt/memory`. The worker downloads each store to `/mnt/memory/<store-name>/`, so the user that runs the worker must be allowed to create directories there. Set it up ahead of time, with your worker's user name filled in:

```
mkdir -p /mnt/memory && chown <worker-user> /mnt/memory
```

Without that permission, the worker logs `cannot create the memory store's folder` and `the worker host must make this mount path writable`. It then fails the work item, and the session gets no error event.